**Does the Small Business plugin's rule about keeping codes in the inbox only apply to one-time passwords?**

No, it is broader. The Gmail inbox traps guide in Anthropic's Small Business plugin says authentication material never leaves the inbox, and it lists one-time passwords, verification and security codes, password-reset links, magic sign-in links, API keys and tokens, and multi-factor prompts. Its reasoning is that digests, morning briefs and triage summaries quote email subjects and snippets. Any of those outputs could carry a code into a chat transcript, a saved file or a Slack channel that other people can read. The guide calls a one-time code in a shared channel "an account takeover waiting for someone to notice."